**Q: Before I write a parser: what top-level fields does each thread have when I list a session's threads via Managed Agents on Bedrock?**

Going by the documented example response of List Session Threads in the beta Managed Agents API on Amazon Bedrock, each entry in `data` has `"type": "session_thread"` and two identifiers: its own `id`, prefixed `sthr_`, and a `session_id`, prefixed `sesn_`. It also carries `parent_thread_id`, `status`, the timestamps `created_at`, `updated_at` and `archived_at`, and three nested objects named `agent`, `stats` and `usage`. Without the nested objects, the example thread looks like this:

```json
{
  "id": "sthr_011CZkZVWa6oJjw1rgXZpnBt",
  "archived_at": null,
  "created_at": "2026-03-15T10:00:00Z",
  "parent_thread_id": null,
  "session_id": "sesn_011CZkZAtmR3yMPDzynEDxu7",
  "status": "idle",
  "type": "session_thread",
  "updated_at": "2026-03-15T10:00:00Z"
}
```

Both `parent_thread_id` and `archived_at` are null there, so let your parser accept null for them.